**Data model: what to save for each person who signs in with Claude**

Some information arrives only at sign-in, so an app that uses signing in with Claude (in beta) has to keep it. This Python record holds what later refreshes and revocations depend on.

```python
from dataclasses import dataclass
from typing import Optional

@dataclass
class ClaudeLogin:
    sub: str
    signin_email: Optional[str]
    signin_email_verified: bool
    refresh_token: Optional[str]

def email_is_verified(login: ClaudeLogin, refreshed_claims: dict) -> bool:
    # For a validated ID token from a refresh whose scopes include email
    if refreshed_claims["email"] == login.signin_email:
        return login.signin_email_verified
    return False
```

`sub` identifies the account. A refresh whose scopes include `openid` returns a new ID token with the same `sub`. That token drops four claims: `nonce`, `auth_time`, `email_verified` and `amr`. Since it has no `nonce`, validation of a refreshed ID token must not check one.

The two `signin_` fields are written at every sign-in to the app: the address, and whether the ID token included `email_verified`. When a refresh's scopes include `email`, the ID token reports the account's current address, and the absence of `email_verified` there says nothing about verification. The function `email_is_verified` applies the rule. A matching address keeps the status that it had at sign-in, and a different address is unverified.

`refresh_token` must always hold the newest value. A sign-in with `offline_access` creates a sign-in connection between the person and the app. Ending that connection, with all of its access and refresh tokens, means sending the newest refresh token (or the access token issued with it) as `token` in a revocation request. A stored token from before the person's most recent sign-in with `offline_access` can't end the connection.